Encryption settings in the setup file for Enterprise Frontier Safeguards (EFS, in beta) customer-owned storage, the CloudFormation or Terraform file that creates your AWS resources, cover both the key and the bucket. The KMS key is single-region, has rotation on, and resides in the same AWS account and region as the bucket. The bucket uses that key for default encryption, refers to it by key ARN, and has S3 Bucket Key turned on.